`session.status_idle` is the event that ends a Python event loop for a Claude Managed Agents (beta) session, provided `event.stop_reason` is set and its `type` equals `"end_turn"`. The loop opens the stream first, sends a `user.message` second, and then iterates, reading text blocks from `event.content` on each `agent.message`:

```python
with client.beta.sessions.events.stream(session.id) as stream:
    client.beta.sessions.events.send(
        session.id,
        events=[
            {
                "type": "user.message",
                "content": [{"type": "text", "text": "What's the weather in Tokyo?"}],
            }
        ],
    )
    for event in stream:
        match event.type:
            case "agent.message":
                print("".join(b.text for b in event.content if b.type == "text"))
            case "session.status_idle":
                if event.stop_reason and event.stop_reason.type == "end_turn":
                    break
```